# Scenario: a deleted organization still affects a new EFS setup

Mei's company deleted an Anthropic organization that had connected customer-owned storage. She is now connecting an Amazon S3 bucket in the same AWS account for the replacement organization, under Enterprise Frontier Safeguards (EFS, in beta).

**Test setup**, the Claude Console's check of the bucket, fails on one item: "Another organization's External Storage". External Storage is Anthropic's record of a bucket. The check trips when another Anthropic organization has used part of the setup, and a deleted organization's storage destinations can count. It also trips when a different AWS account has the bucket name in use.

Mei doesn't need a new AWS account. She confirms that she deployed the file the dialog gave her for this bucket and tests again. It fails once more, so she moves to a new bucket name with a separate key and roles, the same step she would take had no other organization used the account. She starts at **Connect storage**, because **Finish setup** would reuse the account and name she already entered. The new bucket passes. Had it failed identically, she would have told her Anthropic account team.

The first time she selects the bucket for a workspace and saves, the checks run again. A refusal can follow if a bucket setting, the KMS key, an IAM role or an AWS organization policy changed since the pass. Another organization's use of part of the setup can cause one too, as can its use of the AWS account when roles have fixed names.

If the same check were the sole failure at save, its location would decide. Under **Sealed Safety Data storage**, she would repeat **Connect storage** with another new name, key and roles. Under **Safety Case and Transcript storage**, she would contact the account team.